**What is ZSky? I came across the name while browsing Claude plugins.**

ZSky is a plugin listed on the Claude marketplace at claude.com/marketplace/plugins/zsky. Its purpose is finishing images that you already have, inside Claude. You bring an existing file, and the plugin does the production work around it. The listing names jobs such as a YouTube thumbnail or cover with a correctly spelled headline, a matched ad set exported from one image, a product cutout placed on a backdrop, exact sizes and file conversion. The listing describes it as a finishing tool and says that it generates no images, video or audio.